**Controls on agents using Webflow MCP**

Webflow MCP, the connection between Claude and the Webflow website platform, comes with three controls, according to the Webflow listing on the Claude marketplace. Agents work inside the roles and permissions that the Webflow workspace already has. They follow Agent Instructions, which the user writes to tell them how the site should be built. Every action they take is recorded in the site activity log.